**Getting Claude Code into an existing or new dev container**

A project that already has a dev container (development container) configuration needs one addition to gain Claude Code, namely this block, followed by a rebuild:

```json
"features": {
  "ghcr.io/anthropics/devcontainer-features/claude-code:1.0": {}
}
```

A project starting from nothing wraps that block in a JSON object together with an image line such as `"image": "mcr.microsoft.com/devcontainers/base:ubuntu"`. Swap that value for your own base image. A configuration that builds from a Dockerfile has the `image` line dropped. The place to save the result in your repository is `.devcontainer/devcontainer.json`.